Copying files is not enough to finish setting up a Zoom Meeting SDK for Linux demo project, because one symbolic link is also required. The Linux guide in the Zoom plugin for Claude first has you place the SDK headers from `h/` in `demo/include/h/`, put `qt_libs` and the `lib*.so` files in `demo/lib/zoom_meeting_sdk/`, and put the translation JSON file in that directory's `json/` subfolder. Then, inside the library directory, you create the link named `libmeetingsdk.so.1`:

```bash
cd demo/lib/zoom_meeting_sdk/
ln -s libmeetingsdk.so libmeetingsdk.so.1
```